`bash_20250124` is the Anthropic-defined bash tool, and Anthropic's example of an orchestration mode on the Claude API runs it locally. An orchestration mode is a session-level switch under which substantive tasks are fanned out to parallel subagents by default. Those subagents are also given a tool named `report_findings`, whose purpose is to bring their results back as structured JSON instead of prose.